**I manage developer laptops for our company. We use the security-guidance plugin in Claude Code, and I'd love one shared set of review rules without touching every repository. Possible?**

Yes. Push the user-scope rule file to `~/.claude/` on each machine through device management. User-scope files apply to every project on the machine, so no repository needs changing.

Two files can be distributed this way. `claude-security-guidance.md` is a plain-language checklist that the plugin's model-backed reviews load as extra context. `security-patterns.yaml` holds string or regex rules for the per-edit check, and its YAML form needs PyYAML to be importable.

The plugin concatenates your file with any project and project-local files, and the guidance shares a combined 8 KB cap. These rules guide the reviewer and don't block writes.